**Q: When I list MCP servers with their status, I decide which ones to trust by matching `name` against an allowlist. A colleague says that's the wrong field. Is she right?**

She is. On the TypeScript Agent SDK's `McpServerStatus` type, use `source` to decide how far to trust a server. It says where the server's definition came from and uses the same values as `source` on `McpServerProvenance`: `sdk`, `plugin`, or a configuration scope such as `user`, `project` or `dynamic`. Only your application's own in-process server reports `sdk`, whatever name any other server is registered under, which is why `source` is a sounder basis than `name`.

If a server reports a `source` you don't recognize, treat it as you treat any server whose `source` isn't `sdk`. The field is optional in the type and requires Agent SDK v0.3.274 or later.